# Log vocabulary for MCP tunnels in Claude Enterprise

Two logs matter on an install of the tunnel stack. The `tunnel-client` log covers the connection to Anthropic, and the `mcp-proxy` log covers the TLS handshake and routing to your MCP server. For a research preview tunnel, these readings apply from release 3.0.0.

**`relay authenticated`** (tunnel client). Anthropic accepted the connect token. On a healthy install, these lines list your route names. They are limited evidence: they prove neither that the connection is still up nor that the domain and certificate are right. For a server that has a connector, follow up with a real tool call.

**`at capacity`** (tunnel client). A healthy check has none. Treat one as the tunnel being at capacity, except when it is an older line from a Helm pod that shows `2/2`.

**`tls handshake failed`** and **`refused inner TLS handshake`** (proxy). Either message means the TLS handshake between Anthropic and the proxy failed.

**`request completed`** (proxy). This line carries your MCP server's status for a routed request. When it isn't written at the routing stage, the proxy logs a proxy error, a category that includes `421` and redirects.

**`request_host`** (field on `request completed`). It holds the connector's hostname, which is how you pick out the line for your test call.

**`status`** (field on `request completed`). It holds what your MCP server returned:

- `200` or `202` at the time of the request confirms that the tunnel works.
- `401` is normal when it comes before sign-in.
- `404` can point to a wrong path in the connector URL.
- Any status for the call other than the expected ones above, `404` included, or no line at all, calls for finding where the request failed.